**Did the invitation go out?**

Leila coordinates her organization's application to a verification program. A colleague who was supposed to take a role in it says no email has reached him, and she wants to know whether anyone sent one before she chases the matter further.

The Claude Compliance API activity feed answers that question. The activity type `verification_program_role_invite_sent` records that a person was invited by email to hold a role in the organization's verification program. An administrator can filter `GET /v1/compliance/activities` to that type alone:

```http
GET /v1/compliance/activities?activity_types[]=verification_program_role_invite_sent
anthropic-version: 2023-06-01
```

Results are newest first by default. Activities become queryable after a short ingestion delay, so an invitation sent moments ago may not be listed yet. The application itself is a different type, `verification_program_application_created`.